**When a policy line can't become a rule**

Two lines of the fictional gambling clause stayed out of the rules in the sample compile of the Claude Cookbook content moderation guide. Confirming that an advertiser holds a gaming license depends on looking up outside data, and "21+ preferred" expresses a preference that nothing can violate. Each was recorded with its clause number in `policy_ref`, its wording in `policy_text`, and an explanation in `reason`. The ruleset key that collects such entries is `uncompilable`. The example policy does not reflect real advertising requirements.